If an identity provider demands a port in the redirect URI, the administrator of a self-hosted Claude Managed Agents server picks a fixed one, as in `http://127.0.0.1:8123/callback`, and developers pass `-listen 127.0.0.1:8123` to `cma-server-admin login`. A second exception uses the host name `localhost` in place of the IP address: the registered URI is `http://localhost/callback` and the flag is `-listen localhost:0`. That second pairing belongs to Microsoft Entra ID. Both cases replace the usual `http://127.0.0.1/callback`.